A database administrator at an online bookshop keeps receiving warnings that belong to the payments team, and one disk warning fires far too often. She wants to know whether Claude, connected to the shop's Grafana Cloud stack, has any way to work on this.

The Grafana Cloud plugin in the Claude marketplace says it can act on alerts, and the tools it lists for alerting include these three:

- `alerting_manage_rules`
- `alerting_manage_routing`
- `get_alert_group`

The names separate her two problems. The noisy disk warning is a matter of rules, which points to `alerting_manage_rules`. Warnings reaching the wrong team are a matter of routing, which points to `alerting_manage_routing`. The third, `get_alert_group`, is named for fetching an alert group. Before she can use any of them, an administrator must have accepted the Grafana Assistant terms and conditions, and she needs the Assistant Cloud MCP User role.